To find out which user's connection accessed which resource, with what operation and at what time, an administrator of Claude's Microsoft 365 connector can look on the Microsoft side. Every Graph API call from the connector is recorded there and kept for as long as the organization's Microsoft 365 audit policy says. Authentication and tool execution events are logged additionally by Anthropic. The Microsoft record is the organization's Microsoft 365 audit log, reached through the M365 Compliance Center.